# Decision Guide: Reporting a Finding in a Common Room Watchlist

The Common Room watchlist skill reports only changes that the data shows. Its reference period is the window: the last 7 days unless the seller supplies a start date, stated in the report's heading. No record of the previous run is kept, so a scheduled run, such as one every Monday morning, relies on its prompt naming a matching window like "since last Monday". The questions below decide how a finding is worded.

**Is it a score, an intent level, or an opportunity stage or amount?**
Scores and CRM fields arrive as current values without history, so Claude is told never to write one as old → new.
- A dated activity or signal in the window shows the movement: report it as a change.
- No such evidence exists: show the current value as context.

**Is it an account's visit to a high-intent page?**
These pages are pricing, docs, security and integrations, found with `groupWebVisitLastSeen` and `groupWebVisitPagesViewed` on Organizations. The result has no visit date, so the wording is "visited [pages] in the window".

**Is it a newly engaging contact?**
The query uses `memberLastActivity` or `memberWebVisitLastSeen`. Dated activity comes from `recentActivities`, while a web visit reads "visited in the window".

**Is it hiring or news?**
Matching Organizations come from a nested `"JobOpening"` group (`jobOpeningFirstSeen`) or `"NewsItem"` group (`newsPublishedAt`), sorted by lead score. The skill leaves out `recentJobOpenings` because of its full job descriptions, and skips `recentNews` across many accounts because it is about 5KB per account.
- The account is in the top 10: read up to 5 items by `organizationId`, newest first by `firstSeenAt` or `publishedAt`.
- The account ranks lower: list it by name as "hiring in the window" or "in the news in the window", and say how many weren't read in detail.